**`"drop_block"`: successful requests, unrepaired history**

`prefix_mismatch_behavior: "drop_block"` (Claude API, beta `thinking-binding-controls-2026-08-01`) lets a request succeed by dropping `thinking` blocks whose preceding history changed. The edit remains. The prompt cache is invalidated from the first dropped block onward, Claude can spend more output tokens redoing reasoning it can no longer read (every turn, if something changes every turn), and output quality and latency can be affected. Use it for measurement, a recorded stopgap or a planned drop, run evals on your own workload before relying on it, and do not leave it on to conceal an edit your code keeps making.